One beta header, and only one, is listed as a requirement for requests that work with Claude's cloud-hosted agent sandboxes. These sandboxes belong to Claude Managed Agents, a beta feature in which an environment of `type: cloud` describes the container configuration and each session runs in a fresh container of its own. A developer assembling such a request includes the header whose value starts with the feature's name and ends in a date: `managed-agents-2026-04-01`.